"Dead dial" is the verdict on a Claude model family when, during a cost search over a model × effort grid, a step to higher effort leaves realized thinking tokens where they were. In that grid a row is one model, and moving right means more effort. Once the dial is found dead, the cells further right amount to the same cell sold at a higher price, so the search treats the row as exhausted and spends no more probes on it.